**Claude Tag API: purpose and availability**

The Claude Tag API is a beta API for managing Claude Tag in Slack. Only Claude Enterprise organizations can use it. Claude Tag itself is a claude.ai product, so it has no connection to the Claude Console. It is also unrelated to Claude Platform organizations, to Claude Platform workspaces, and to API usage. A developer who already works with the Console should treat Claude Tag as a separate product that lives on the claude.ai side.